**How the Claude API represents the parties a platform serves**

A platform built on Claude may serve the end-users of its product, or it may resell Claude access to other companies. The Claude API can hold a record of each such entity, called a user profile. When the platform fetches one of these records by ID with the beta Get User Profile endpoint, the response comes back as an object of the type `BetaUserProfile`.